**Q: Looking for the EFS-specific Admin API procedure for the bucket and workspace steps. Is there one?**

Those steps borrow an existing procedure. For a platform offering Enterprise Frontier Safeguards (EFS) to its customers on Claude Platform, step 3 (connecting the bucket) and step 4 (creating the workspace with EFS on) follow the Admin API steps for customer-owned storage. Pay attention to the credential you use. It should be one obtained as described under "Authenticate your requests." The credential for onboarding calls is a different one and is the wrong choice for these two steps. Run the work as an Organization Admin, in the organization that carries your customers' traffic.